**Questions and Answers about Optilogic for Claude**

*What does a user work with in Optilogic?*
According to its Claude Marketplace listing, Optilogic gives users a live digital twin of their current supply chain, that is, a model of the network as it stands. Agentic AI drives it, combining mathematical optimization with simulation and demand modeling.

*What time frame do its decisions cover?*
The listing says support spans the full horizon. That range begins with day-to-day operational response and extends to long-term network, transportation, inventory and production strategies.

*Which risks does it score?*
Optilogic says it scores five kinds of risk across a network: single-source dependencies, concentration of demand, facilities or suppliers, geographic exposure, capacity, and transport-time risk. The stated purpose is to show users where to focus before a disruption.

*Is a paid account necessary?*
No. An Optilogic account is required, but a free one qualifies, as does a paid one. The user is sent to Optilogic to sign in and authorize access.

*What does the listing say about data?*
It states: "Your data and models stay secure and isolated in your own account."

*Which tools relate to files, folders and databases?*
The file tools are `list_files`, `read_file`, `copy_file`, `move_file`, `delete_file` and `share_file`. Folders have `delete_folder` and `share_folder`. For databases, the plugin includes `create_database`, `list_databases`, `list_database_templates` and `rename_database`.